Months earlier, Tomasz had fixed his Claude Code setup to Opus 4.1 so that his refactoring sessions always used the same model. After an update in early March 2026 he saw that his sessions were running on Opus 4.6, although he had changed nothing, and he suspected a corrupted config.

His config was fine. Claude Code 2.1.68, released March 4, 2026, removed Opus 4 and Opus 4.1 from Claude Code on the first-party API. Anyone who had pinned either model, meaning they had selected that specific version, was moved to Opus 4.6 automatically, so Tomasz did not need to migrate by hand. The removal was stated for the first-party API specifically. Running `claude --version` shows which Claude Code version is installed, which let him confirm that he was on 2.1.68 or later.